Lawyers in South Korea have to balance client meetings and court appearances against time-consuming documentation, and a single case can require hours of research and document preparation. To cut that time without losing the high accuracy that sensitive legal work needs, Law&Company built an AI legal assistant on the Claude Platform. That assistant is SuperLawyer, which Anthropic's customer case study calls the first of its kind in South Korea.